Messages sent after a project chat moves into a Cowork cloud session are one example of activity that Claude Enterprise project analytics used to omit. On November 23, 2026, Anthropic announced that a November 24, 2026 fix would count most such messages, starting with data for November 20, 2026 (UTC) and leaving prior days untouched. Repeating an earlier pull for the covered days can yield additional projects and higher `distinct_user_count`, `message_count`, and `distinct_conversation_count`. The endpoint is Get Chat Project Usage in the Claude Enterprise Analytics API.